**Q: Our ticketing system and a couple of databases live on a private network. Can a Claude Managed Agent use them without us putting anything on the public internet?**

MCP tunnels are the feature meant for that. Anthropic announced them on May 19, 2026 in research preview, with access by request. They connect Claude Managed Agents to Model Context Protocol (MCP) servers inside your private network without exposing those servers to the public internet. Anthropic lists internal databases, private APIs, knowledge bases and ticketing systems as things that become tools your agents can call. The connection runs through a lightweight gateway that you deploy, which makes a single outbound connection.